**`ActivityListResponse`**

`ActivityListResponse` is the type that Anthropic's Compliance API reference gives for the activities endpoint, `GET /v1/compliance/activities`. It is a union, meaning that a value takes the shape of one of several alternative types. The union has 714 members. The first three named are `AbuseDecisionReceived`, `AccountDeleted` and `AccountMigrationCompleted`, and 711 more follow them.

```
ActivityListResponse = AbuseDecisionReceived or AccountDeleted or AccountMigrationCompleted or 711 more
```